The `smb-onboard` connector priority matrix in Anthropic's Small Business plugin pairs each primary headache with two tool categories and a prove-value recipe. Cash flow or invoicing maps to an accounting ledger first, then payments or point of sale, with `cash-flow-snapshot`. General or unsure maps to mail first, then an accounting ledger, also with `cash-flow-snapshot`. Selling online or stock maps to a storefront or point of sale that holds orders and stock, then an accounting ledger, with `inventory-planner`.